**Monitoring note: signals to watch when the status code looks fine**

An alert on 400 responses catches only some of what goes wrong with extended thinking, the deprecated Claude API setting that fixes a thinking budget through `budget_tokens`. The four signals below arrive without an error, so our dashboards and reviewers look for them directly.

*Responses with no thinking block.* The Claude API serves a request with thinking off whenever the assistant turn in progress doesn't begin with a thinking block. Two code paths lead there. One is a tool loop that rebuilds the assistant turn and loses the block; the loop has to return that turn complete, thinking block first. The other is a request that ends with a prefill, meaning text we wrote ourselves as the opening of the assistant's reply. When the signal fires, inspect the end of the outgoing request.

*Cache hits at zero.* Compare `budget_tokens` across the requests of one conversation. The number belongs to the cached prompt, so a different value makes cached messages miss. Choose the budget once and hold it until the conversation ends.

*Thinking that stays flat after an effort change.* Under extended thinking, the budget controls thinking depth. Whoever wants more or less thinking should edit `budget_tokens`, and should do so between conversations to keep cache hits.

*No thinking between tool calls on Claude Opus 4.6.* Seeing `interleaved-thinking-2025-05-14` in the request logs proves nothing for this model, because Claude Opus 4.6 ignores that beta. Traffic that needs Claude Opus 4.6 to think between tool calls belongs on adaptive thinking.